Keeping a participant list current in an application built on the Zoom Video SDK for Web means following three things: arrivals, departures and changes to existing participants. An arrival triggers `user-added`, and a departure triggers `user-removed`. A change in properties such as name, mute status or video status triggers `user-updated`. The partner-built Zoom plugin in Anthropic's knowledge-work-plugins repository groups these under the Participant category of its event reference table.

```javascript
client.on('user-updated', (payload) => {
  payload.forEach(user => {
    updateParticipantUI(user);
  });
});
```

Here `updateParticipantUI` stands for the application's own interface code.